**Q: `/ship` on our Bitbucket repo printed `Claude Code's network settings, your organization's policy`. Should I just edit the settings until it goes through?**

Only if whoever set that network setting agrees. On GitLab, Bitbucket, or Azure DevOps, this message from Claude Code's `/ship` command means that a setting or a policy stops the web API call. Two examples are your code host being listed in `sandbox.network.deniedDomains`, and a managed domain allowlist that doesn't include `api.bitbucket.org`.

When the cause is a network setting and the person who set it agrees, change it. In any other case, push your branch yourself.